A member of a Claude Team or Enterprise organization may open Settings > Privacy to download their chats and find no "Export data" button. Members on these plans can export only after an organization Owner or Primary Owner enables it, so the next step is to check with an owner. The setting to ask about is named "Allow members to export their own data".